**How an MCP tool returns output in several formats**

A tool's answer need not be a single string. The Model Context Protocol (MCP, version 2026-07-28) lets a server respond to `tools/call` with a list of content objects, which makes room for text, images, resources and other formats. A client finds that list in the `content` field of the result, alongside `resultType` and a `_meta` block identifying the server. In abbreviated form, a text-only result has this shape:

```
{"resultType": "complete", "content": [{"type": "text", "text": "..."}], "_meta": {"io.modelcontextprotocol/serverInfo": {...}}}
```